During code review at a property-management company, Lukas notices that a colleague's Android app switches on the tenant's camera as soon as the call screen opens, while the app is still connecting. The app uses the Zoom Video SDK, and he wants to know whether that order is the recommended one.

It differs from the guidance in the Zoom plugin for Claude. The plugin's Android Lifecycle Workflow page says in step four: "Start local camera/mic only after successful join." The condition is a successful join, so an attempt still in progress does not meet it. The page's flowchart shows the same order, with "Start local media" coming after "Join session" and "Bind event listeners".

Lukas asks his colleague to move the code that starts the camera and microphone, so that it runs once the app has joined the session with its session name/topic, display name and token.